`option.WithQuery()` and `option.WithJSONSet()` are request options in the Anthropic Go SDK for the Claude API that send parameters the library's types don't cover. They differ in destination: `option.WithQuery()` writes an undocumented parameter into the query string, while `option.WithJSONSet()` writes an undocumented field into a JSON request body. Each comes from the `option` package, whose functions return a `RequestOption` that can be supplied to the client or to one request.

```go
client.Messages.New(context.TODO(), params, // params is an anthropic.MessageNewParams
	option.WithJSONSet("some.json.path", map[string]string{"my": "object"}),
)
```